**A database restore can undo a pause**

A database restore on a self-hosted Claude Managed Agents server drops any pause request or forced stop that is newer than the backup being restored. With that record lost, agents can work again. For example, restoring Monday's backup on Wednesday loses a pause requested on Tuesday, so the agent that was stopped is free to take work after the restore.